**OTLP requirements for the Claude Desktop 3P collector**

OTLP, the OpenTelemetry protocol, is what a receiver has to implement to accept the telemetry export from Claude Desktop on third-party (3P). The receiver must support OTLP over HTTP in both encodings, protobuf and JSON, which an OpenTelemetry Collector does by default. Some logging or SIEM platforms accept only their own HTTP ingestion format. For those, run an OpenTelemetry Collector that receives OTLP and forwards it to the platform, and put the collector's address in `otlpEndpoint`.